**SDK thread helper and failures before a response starts**

The SDK's thread helper, used with Claude Messages API message threads (beta header `message-threads-2026-08-12`), discards the input of a call that fails before any response begins. API errors count among those failures. After one, the messages you handed to that call are no longer part of what the helper holds. Keep a reference to them until the call succeeds, and pass them in again after a failure. With async tools, those messages may include a tool result.